**Editing your fallback choices in the middle of a threaded conversation**

On a Claude API message thread (beta) that was created with server-side fallback, you can send a different `fallbacks` value on turn five than on turn one, and the thread accepts it. What you can't do is stop sending the parameter, or begin sending it on a thread created without it. Either change on a request with `"thread": {"type": "continue", "previous_message_id": "<previous id>"}` is rejected as a 400 error whose code is `thread_fingerprint_mismatch`.